**Enterprise Admin Console: data terms and drawing features**

The Enterprise Admin Console, when an organization uses it to manage Claude Desktop on third-party (3P), brings two rules for visual answers. If the organization is HIPAA-ready, Claude doesn't draw, so conversations get none of the charts, diagrams, or question forms that the app shows in its own frame. If the organization has zero data retention, Claude Code's chart tool is off. That tool is the one that Claude can use for charts in Code sessions on macOS and Linux.